**Q: What skills come with the AWS Startups Solution Architecture plugin?**

Six skills are included, according to the plugin's Claude marketplace listing:

- agentcore-patterns, for automated agents whose output is published under their own identity and carries weight in someone else's work
- cost-regression-check, for infrastructure-as-code changes at a company with a fixed monthly AWS ceiling
- hcls-stack-check, which reads an AWS account's resource inventory
- multi-tenant-isolation, for tenant isolation in a multi-tenant SaaS on AWS
- self-hosted-llm-batch-inference, for recurring offline inference with a self-hosted model
- self-hosted-llm-serving, for deciding whether to serve an open-weight or fine-tuned LLM online

The last two both concern self-hosted language models, one offline and one online.